**Q: New to skills here. I want the one that helps you choose research problems, just for my own use in Claude.ai. How do I get it into my account?**

The one you mean is the Scientific Problem Selection skill, and an individual Claude user adds it by uploading a file:

1. Download the ZIP file for the scientific-problem-selection skill.
2. Open skills in Claude and select Add.
3. Choose the upload option, then select the skill zip file you downloaded.

If skills or the Add option is missing at step 2, search Settings for "Code execution" and make sure it is on. On a Team or Enterprise plan, contact your team admin about it.